**Q: I'd love to try the Exotool plugin for Claude, but I've never used Exotool before. Do I have to go off and create an account somewhere before I can even begin?**

No, you can create the account during setup. The Exotool plugin, which builds Progressive Web Apps (PWAs) from your descriptions, comes with its own Exotool connector. To start, you connect that connector and sign in. Anyone who has no Exotool account can sign up for one on the sign-in page itself. An account is still needed, because Claude designs the app's screens, logic and stored data in your Exotool account. The order for a newcomer is to connect the bundled connector, sign up on the sign-in page, sign in, and then describe the app.